**Q: Opus is the priciest Claude tier with the biggest context window, isn't it? That's how I've been explaining the lineup to my team.**

Neither part holds for the current lineup. Claude Fable 5.2 has the highest price, and all four models share a 1M-token context window and a 128K max output on the synchronous Messages API.

| Model | Input / output per million tokens | Thinking |
| :-- | :-- | :-- |
| Claude Fable 5.2 | $8 / $40 | Adaptive (always on) |
| Claude Opus 5.6 | $4 / $20 | Adaptive (always on) |
| Claude Sonnet 5.6 | $2 / $10 | Adaptive (always on) |
| Claude Haiku 5.5 | From $0.10 / $0.50 | Adaptive |

Adaptive thinking means the model decides how much to think, steered by effort. Haiku 5.5 is the only one of the four not listed as always on.